**How do I keep old schedules from firing after a restore?**

*We archived several scheduled deployments after our self-hosted Claude Managed Agents backup, taken on 0.20.0. They stay archived, right?*

They don't. For backups from 0.20.0 or later, scheduled deployments follow the backup's schedules regardless of later archiving, pausing or editing. Pause them all before starting the server, and keep the output, which lists the paused IDs.

On Kubernetes, connect to `<database>` as `<role>` from your connection string:

```sql
UPDATE deployments SET paused = TRUE, next_run_at = NULL
  WHERE archived_at IS NULL AND NOT paused RETURNING id;
```

On Docker Compose, use the old release's Compose directory:

```bash
docker compose exec -T postgres sh -c 'psql -U "$POSTGRES_USER" -d "$POSTGRES_DB" \
    -c "UPDATE deployments SET paused = TRUE, next_run_at = NULL WHERE archived_at IS NULL AND NOT paused RETURNING id"'
```